The `dcf-model` skill in Anthropic's financial-services repository lists five best practices for constructing a discounted cash flow (DCF) model in Excel. Build incrementally, completing each section before moving to the next. Test while building by entering sample numbers to verify formulas. Use a consistent structure, so that similar calculations follow similar patterns. Comment complex formulas, adding notes for unusual calculations. Build in checks, specifically sum checks and balance checks where applicable.